`/monday-brief` is the weekly brief workflow in Anthropic's Claude for Small Business. An owner can also trigger it by asking "give me my Monday brief". It produces a single page covering the cash position, last week's sales against the week before, what moved in the pipeline, which invoices are overdue, and the three things that need the owner that week.